# Where Claude Code keeps auto memory, and when it uses it

Auto memory in Claude Code lives in a directory that Claude reads from and writes to. Two settings keys govern it: `autoMemoryDirectory` chooses the location, and `autoMemoryEnabled` decides whether the feature runs.

When no location is configured, each project gets its own folder at `~/.claude/projects/<project>/memory/`. To store auto memory somewhere else, give `autoMemoryDirectory` a string containing an absolute path or a path that begins with `~/`:

```json
{
  "autoMemoryDirectory": "~/my-memory-dir"
}
```

All four settings files accept this key: user (`~/.claude/settings.json`), project (`.claude/settings.json`), local (`.claude/settings.local.json`) and managed (the settings an organization deploys). The project and local files carry a condition. A cloned repository can supply them, so Claude Code honors `autoMemoryDirectory` from those two files only under the workspace trust rule that also applies to hooks.

The on/off switch, `autoMemoryEnabled`, is a Boolean that defaults to `true` and can likewise go in any settings file. With `false`, Claude stops both reading from and writing to the auto memory directory:

```json
{
  "autoMemoryEnabled": false
}
```

The file does not have to be edited by hand. Toggling auto memory with the `/memory` command during a session writes this key into your user settings.

An explicit `true` adds nothing to the default, because it behaves exactly as an unset key does. Auto memory remains on unless something with higher rank disables it for the session, such as the `--bare` flag, safe mode or the `CLAUDE_CODE_DISABLE_AUTO_MEMORY` environment variable. That variable outranks the key for one session in either direction, so it can disable auto memory that the key leaves on and enable auto memory that the key turns off.